An e-commerce developer needs Claude to reach a shipping carrier's service, but storing the secret fails with `400` and `credential_host_restricted`. Dropping the host isn't an option.

With the Claude Tag API, a beta for Claude Enterprise organizations only, the cause is a domain entry (a network rule) in one of the organization's Bundles. The developer works through these steps:

1. List the Bundles and read each one's domain entries.
2. Find a block entry matching the carrier's host. Entries that require approval show up as block entries too.
3. Decide whether lifting the block is safe everywhere that the entry's Bundle applies.
4. If so, update the entry to list only the hosts that must remain blocked, replacing any wildcard that covers the carrier's host. When no such hosts remain, delete the entry.

Should the API refuse that update or deletion, the developer makes the change in claude.ai.